Players of a text adventure built on the Claude API judge it by how soon the narrator starts talking. The developer wants that pause shorter, but the studio also insists that a whole scene must still finish within ten seconds. An earlier tweak improved one and quietly worsened the other.

Rule 1 of the five decision rules in a measured latency search, where many latency changes are compared on an eval, is the place for both. It names the wait being measured, here the pause before the first words, and the percentile at which it is read. When the user watches a second wait that has a limit, the limit goes into the same rule. The ten-second limit on a full scene is held to the same test as the quality bar. The rule is written in the report file before the first comparison.